Mythos models (claude-mythos-preview, claude-mythos-5, claude-mythos-5-1, claude-mythos-5-2) and Fable models (claude-fable-5, claude-fable-5-1, claude-fable-5-2) can cite documents that a developer supplies. So can the Opus models claude-opus-4-5-20251101, claude-opus-4-6, claude-opus-4-7, claude-opus-4-8, claude-opus-5, claude-opus-5-5 and claude-opus-5-6, the Sonnet models claude-sonnet-4-6, claude-sonnet-5, claude-sonnet-5-5 and claude-sonnet-5-6, and the Haiku models claude-haiku-4-5-20251001 and claude-haiku-5-5. The feature these twenty Claude models have in common is search results, in which the documents are sent as `search_result` content blocks.